Narrow jobs such as context distillation and targeted tool use go to Haiku, because the question is specific enough for a smaller model to answer well. Sequencing strategic output into structured planning steps goes to Sonnet. Understanding the problem, setting direction and running the orchestration loop fall to Opus. The aim of this split is to optimize cost and latency by fitting the Claude tier to the complexity of the task, and it is the routing CodeRabbit was using when Anthropic described its planning system on May 27, 2026.